Extra runtime and token costs on each scheduled run are something to weigh before turning on async tools for a deployment in Claude Managed Agents (beta). Timing matters as well. A session reads the deployment's setting once, when it starts, and works from that copy, so switching async tools on or off shows up with the following run. The field that sessions copy from the scheduled deployment is `async_tools`.